**List Compliance Roles: request and record fields**

List Compliance Roles returns the roles defined on a single organization through the Claude Compliance API, and it requires a Compliance Access Key with `read:compliance_org_data`.

```bash
curl --fail-with-body -sS \
  "https://api.anthropic.com/v1/compliance/organizations/91012d09-e48b-438e-a489-1bebfd8fa6f9/roles" \
  -H "x-api-key: $ANTHROPIC_COMPLIANCE_ACCESS_KEY" \
  -H "anthropic-version: 2026-10-21"
```

The paginated `data` array holds records with `id` (prefixed `rbac_role_`), `name`, `description`, `created_at` and `updated_at`. For one role whose ID is known, Get Compliance Role returns that record under the same scope.